`anthropic`, `streamlit` and `python-dotenv` are the Python packages required by Anthropic's customer support agent guide, which builds a Claude chatbot that answers product questions, stays on topic and generates quotes through tool use. A single command installs them:

```bash
pip install anthropic streamlit python-dotenv
```

Following the guide also takes Python 3.10 or later and a Claude API key set as the `ANTHROPIC_API_KEY` environment variable.